A developer who wants Claude Sonnet 5.6 to think more or think less has exactly one request parameter for the job. Thinking budgets aren't accepted by this model, and thinking can't be switched off, so the amount is governed by effort. The value goes under the `effort` key of `output_config` in a Messages API call, as in this Python SDK example:

```python
client.messages.create(
    model="claude-sonnet-5-6",
    max_tokens=4096,
    output_config={"effort": "medium"},
    messages=[{"role": "user", "content": "..."}],
)
```